Before wiring Claude into a poetry club's newsletter tool, a volunteer wants the smallest possible C# test: ask for one short poem and confirm that a streamed request works.

A streaming call in the Claude API C# SDK begins with a `MessageCreateParams` object, which holds the model, the token limit and the messages. This test imports `Anthropic`, `Anthropic.Helpers` and `Anthropic.Models.Messages`, sets `Model` to `claude-opus-5-6` and `MaxTokens` to 64000, and supplies a single `UserMessageParam`:

```csharp
using Anthropic;
using Anthropic.Helpers;
using Anthropic.Models.Messages;

var parameters = new MessageCreateParams
{
    Model = "claude-opus-5-6",
    MaxTokens = 64000,
    Messages = [new UserMessageParam { Content = "Write a haiku" }]
};

var message = await client.Messages.CreateStreaming(parameters).Aggregate();
```

The object is passed to `client.Messages.CreateStreaming(parameters)`. `Aggregate()` suits a test that only needs the final `Message`. To handle events too, the volunteer would replace it with a loop over `.CollectAsync(aggregator)` using a `MessageContentAggregator`, as each pass over a stream sends a new request.